**Reviewing a PR that copies Anthropic's `moderate_message` Python function. Why brackets for one key and `.get()` with a conditional for the other two?**

The decision itself is read directly, and the details are read only if they apply. `assessment` is Claude's parsed JSON verdict:

```python
contains_violation = assessment["violation"]

violated_categories = assessment.get("categories", []) if contains_violation else []
explanation = assessment.get("explanation") if contains_violation else None

return contains_violation, violated_categories, explanation
```

`violation` is the Boolean that everything else depends on. When it is true, the function pulls the violated categories and the explanation. When it is false, the function skips both lookups and substitutes an empty list and `None`. The prompt marks `explanation` as optional and asks for it only on violations. Callers get the same three values back in either case.